So that `python` and `pip` commands run with the correct interpreter, Claude Code in VS Code activates the Python virtual environment automatically. This VS Code behaviour arrived in release 2.1.21 of Claude Code, Anthropic's agentic coding tool, and it can be configured through a setting named `claudeCode.usePythonEnvironment`.